# How to authenticate Claude Code with claude.ai in an automated environment

Automated jobs and SDK environments can authenticate with claude.ai through OAuth environment variables instead of `/login`. Set them in the shell, as shown here, because Claude Code ignores all three in project and local settings.

## Option 1: an access token

1. Run `claude setup-token` to generate the token.
2. Export it before launching:

```bash
export CLAUDE_CODE_OAUTH_TOKEN="your-access-token"
claude
```

This token wins over any keychain-stored credentials. Claude Code keeps using it for the entire session unless you run `/login`. When it expires, generate another with `claude setup-token` and restart Claude Code.

## Option 2: a refresh token

Supply the refresh token together with the scopes it was issued with, separated by spaces. The scopes variable is mandatory whenever the refresh token is set.

```bash
export CLAUDE_CODE_OAUTH_REFRESH_TOKEN="your-refresh-token"
export CLAUDE_CODE_OAUTH_SCOPES="user:profile user:inference user:sessions:claude_code"
claude auth login
```

`claude auth login` exchanges the token directly, and no browser opens. The exchange replaces the refresh token, so the value works once; a job that repeats this step with the same stored value can't rely on it a second time.

## Limit re-sends after a timeout

A job that should stop rather than keep re-sending can cap how often Claude Code repeats a non-streaming request that times out. This requires v2.1.285 or later.

```bash
export CLAUDE_CODE_NONSTREAMING_TIMEOUT_RETRIES=0
```

At `0`, the first timeout fails the request.